# Lab exercise: sort one legacy request template by model

A template written years ago sets a sampling parameter, a manual thinking budget through `budget_tokens`, and a very large output limit without streaming. For each model on the Claude API, decide what must change, then compare with the answers.

**Claude Opus 4.6.** Turn on streaming, which large outputs require on this older Opus (1M context, 128K max output). Adaptive thinking is supported and recommended.

**Claude Opus 4.7 and Claude Opus 4.8.** One answer serves both, since they share an API surface. Delete `budget_tokens` and the sampling parameter, because both are removed and thinking is adaptive only. A template that is clean for 4.7 needs just the new model ID and re-tuned prompts for 4.8, which adds no breaking changes.

**Claude Sonnet 5.** Delete `budget_tokens` here too. Leaving out `thinking` gives adaptive thinking. A non-default sampling value is rejected, and under API version `2026-10-21` even the default value is rejected, so drop the field entirely.

**Claude Sonnet 5.5.** Adaptive thinking is again the default, at effort `high`. The levels are recalibrated, so an effort chosen on Sonnet 5 needs retesting. For a request with no thinking, use this at effort `high` or below:

```
thinking: {type: "between_tools"}
```

**Claude Sonnet 5.6.** The line above returns a 400, because this model's thinking can't be turned off. An unset effort now means `medium`, so set `high` explicitly to keep the level that Sonnet 5.5 defaulted to.